# How to run a Claude Code self-hosted session on a repository outside GitHub

Claude Code self-hosted environments (public beta, Team and Enterprise plans) run cloud sessions on runners in your own network. A session on a repository from a git host other than GitHub starts from your terminal, inside a checkout of that repository.

**1. Prepare the runner.** Give it git credentials that work with no prompt for `https://<host>/<owner>/<name>`, the address it clones, and let it reach the git host over the network. If the host accepts only SSH, or the runner host holds only an SSH key, add `--git-ssh-rewrite <host>` to the runner command. The flag converts an HTTPS URL to its SSH form, the way `--git-ssh-rewrite github.com` makes `https://github.com/owner/repo` into `git@github.com:owner/repo`, and SSH must also connect unprompted.

**2. Disable the Anthropic git proxy** if the environment's runners use it.

**3. Inspect `origin`.** The remote's host has to be a domain name such as `git.example.com`, or an SSH alias for one, and an alias requires Claude Code v2.1.329 or later. The path has to look like `<owner>/<name>`, so a nested path such as `group/subgroup/name` is rejected.

**4. Push your current branch** to the git host, because that branch is what the runner clones.

**5. Start the session.** Signed in to claude.ai, run `claude -p` in the checkout with `--environment` and the environment's `ccpool_...` ID:

```bash
claude -p "Fix the login bug" --environment ccpool_abc123 --output-format json
```

A created session produces a single line of JSON beginning with `{"ok":true`. An unsuitable `origin` makes the command fail with `requires a git source, but no GitHub remote was detected`.

**6. Review the work.** Sessions push branches, which you review and merge on your git host.